**Q: We run a shared gateway in front of several MCP servers. Can it cache one `server/discover` response and hand it to clients holding different credentials?**

It can when the server marks the result `"public"`. In Model Context Protocol (MCP) version 2026-07-28, the `DiscoverResult` carries a `cacheScope` field that says how widely the response may be reused:

```json
"cacheScope": "public"
```

This value declares that nothing user-specific is in the response. Any client or intermediary, shared gateways and caching proxies included, MAY therefore store it and serve it across authorization contexts. Check the field on each result before sharing, because the permission applies only to `"public"`. For `"private"` results, caches MUST NOT be shared between authorization contexts.